The Claude Security plugin's GitHub Action, `anthropics/claude-plugins-official/plugins/claude-security`, scans code for security vulnerabilities and can use Amazon Bedrock as its model provider. A Bedrock workflow adds `id-token: write` to `permissions`, signs in to AWS with `aws-actions/configure-aws-credentials@v4`, and then turns on the `use_bedrock` input with Bedrock model names for Sonnet and Opus.

```yaml
      - uses: aws-actions/configure-aws-credentials@v4
        if: github.event.pull_request.head.repo.full_name == github.repository || !github.event.pull_request
        with:
          role-to-assume: ${{ vars.AWS_ROLE_TO_ASSUME }}
          aws-region: us-west-2
          # In the scheduled workflow: 21600.
          role-duration-seconds: 14400

      - id: claude-security
        uses: anthropics/claude-plugins-official/plugins/claude-security
        with:
          use_bedrock: "true"
          default_sonnet_model: us.anthropic.claude-sonnet-5
          default_opus_model: us.anthropic.claude-opus-4-8
```